**Confirming that a review prompt change helped**

After rewriting a code-review prompt, for instance to ask for coverage or to set a concrete reporting threshold, a developer needs evidence that the change worked. Pick a subset of the existing evals or test cases, run the revised prompt on it, adjust, and repeat. For Claude Sonnet 5 review harnesses, the gains to validate in this loop are in recall, the fraction of real bugs reported, or in F1 score, which balances that fraction against precision.